The MT Newswires plugin in the Claude marketplace, which serves real-time financial news through an MCP server, lists seven tools. Two names begin with "fetch_news", two begin with "search_news", and the remaining three are `list_metacodes`, `format_news` and `onboarding`. In the order the listing gives them, the tools are:

```
fetch_news_by_security
fetch_news_batch
search_news
search_news_by_metacode
list_metacodes
format_news
onboarding
```